**$5K a year versus $500K a year in SaaS negotiation**

A $500K/year platform the company will build on top of warrants harder negotiation than a $5K/year tool that has easy alternatives. The difference lies in how much the contract is worth and how costly it would be to switch away. Those two measures, contract value and switching cost, are what Claude is instructed to calibrate by in saas-msa-review, the SaaS review skill of the commercial-legal plugin in Anthropic's claude-for-legal GitHub repository.